Devon has just cloned a repository onto a fresh laptop to try automatic labeling of his freelance invoices in Gmail. None of the Python packages that the script needs are installed yet.

The Accounting Email Listener, the Python script in the email-agent demo of anthropics/claude-agent-sdk-demos, offers two ways to install its dependencies. The short way is the setup script, which Devon makes executable and then runs:

```bash
chmod +x setup_listener.sh
./setup_listener.sh
```

If he prefers to see each step, the manual way creates a virtual environment (an isolated set of Python packages) named `venv`, activates it, and installs the requirements into it:

```bash
python3 -m venv venv
source venv/bin/activate
pip install -r requirements.txt
```

The two routes are alternatives, so Devon needs only one of them before he runs the listener.